**Questions and answers: app, browser, or a person?**

These answers apply to Claude Desktop connected to Claude for Government.

**Where do I see what access I have?**
In a browser. Go to your agency's Claude for Government address with `/gateway` added to the end and sign in. The **Account** page of this web portal identifies you and shows your access.

**How do I sign out a place I no longer use?**
The portal's **Sessions** page lists each place you are signed in. Select **Sign out** on the matching row.

**Can I turn off a plugin?**
Yes, in the app. A plugin is a bundle of skills and commands, and the Plugins page lists those already installed. Open one to view its skills and switch it on or off.

**How do I get more plugins?**
Stay on the Plugins page, browse what your organization offers, and install the ones you want.

**What is a diagnostic report, and where do I make one?**
It is a report your help desk may request when something isn't working. Create it in Claude Desktop from the **Help** menu, under **Troubleshooting**, and export it to a file. Review that file before attaching it to your ticket so you know what it shares.

**Who answers which questions?**
Take questions about access or allowance to your organization's owner. Take questions about the Claude Desktop app to your IT help desk.